"Who counts as a returning customer, and who counts as a new one?" A marketing coordinator at a chain of bike shops has to settle this so that his analysis groups customers the same way each month. He needs written definitions of the groups and rules for what goes in each.

The skill for that job is `business-context-audience-segments`, part of the Business Context Skills - Automations.app plugin in the Claude marketplace. The listing says that it drafts business audience definitions and segment inclusion rules for analysis. A segment here is a group within the audience, and its inclusion rules say what falls into it.

The listing also states a limit: the drafting is done "without profiling individuals or exposing personal information." The coordinator gets the skill by choosing "Add to Claude" on the plugin's page, and what it produces is a draft.